A game studio's build engineer, Sven, runs scripts on Linux boxes and Windows machines. He pasted the Linux command for his Claude Code token into a Windows prompt and it didn't take.

The one-year token from `claude setup-token` goes into the same environment variable everywhere, `CLAUDE_CODE_OAUTH_TOKEN`, but each shell has its own syntax.

On macOS, Linux and WSL:

```bash
export CLAUDE_CODE_OAUTH_TOKEN=your-token
```

In Windows PowerShell:

```powershell
$env:CLAUDE_CODE_OAUTH_TOKEN = "your-token"
```

In Windows CMD:

```batch
set CLAUDE_CODE_OAUTH_TOKEN=your-token
```

Sven replaces `your-token` with the value that `claude setup-token` printed, since the command doesn't save it. He picks the form that matches the shell on each machine. Scripts that pass `--bare` are an exception, because Claude Code's bare mode doesn't read this variable.